**How much of the commerce-agents shopping agent a business writes**

A business that wants to put the Claude-based shopping agent from anthropics/commerce-agents in front of its customers uses most of the `shopping_agent` package unchanged. Its own work comes down to one implementation and one object. The implementation is of `StorefrontBackend`, and the object to construct is a `ShoppingAgentConfig`. When the catalog has options and variants that must be expressed as `Product` records, the guide to that mapping is `docs/backends.md`.